# Test plan for a Compliance API client wrapper

This plan lists the behaviors to verify in an internal wrapper around Anthropic's Compliance API, which exposes Claude activity and related records to audit tooling.

**T1: shared request shape.** Build a request for any endpoint. Assert that the path starts with `/v1/compliance/` and that the `anthropic-version` header is set. Both hold for every call.

**T2: key-based organizations.** Configure the wrapper with a Compliance Access Key, then with an Admin API key. In both cases the host must be `https://api.anthropic.com` and the key must travel in `x-api-key`.

**T3: latest event.** The wrapper's "newest activity" call should be equivalent to this request against the Activity Feed, the organization's event list:

```bash
curl --fail-with-body -sS \
  "https://api.anthropic.com/v1/compliance/activities?limit=1" \
  -H "x-api-key: $ANTHROPIC_COMPLIANCE_ACCESS_KEY" \
  -H "anthropic-version: 2026-10-21"
```

Assert that the parser accepts an object with `has_more`, `first_id`, `last_id`, and a `data` array of `Activity` records.

**T4: Claude Models on Google Cloud (Anthropic managed).** These organizations do not create Compliance Access Keys or Admin API keys. For Activity Feed reads and Safety Cases API calls, assert that the wrapper uses the platform's credentials and the platform's base URL with the workspace left off.

**T5: Claude Platform on AWS.** No such keys are created here either. Assert that Activity Feed reads and Safety Cases API calls go to that platform's base URL with that platform's credentials.

**T6: flagged messages.** Reading a flagged message calls for an access token. Assert that this code path takes a token and never substitutes a Compliance Access Key or an Admin API key.

T2, T4, and T5 together show that host and authentication must be configuration values chosen per organization type.